The Salesflare plugin is an entry in the Claude marketplace that links Claude to a person's Salesflare CRM, the customer relationship management system where a sales team keeps its records. Once connected, the user can find sales data, have it summarized and update it from within Claude, with no need to switch to another tool. The listing's tagline is "Manage and explore your CRM in Claude."